Relying on a default for network access is unsafe when you create cloud environments for Claude Managed Agents (beta). A create request that says nothing about the network could leave the sandbox `unrestricted`. Review each script or service that creates environments and make sure every request states the mode itself, preferably `limited` with only the hosts the agent requires. The field to look for is `networking`, which the C# and Go SDKs call `Networking`.